**Annotated run: renaming a configuration key**

This hypothetical trace shows what Anthropic's Haiku coding system prompt block asks of a Claude Haiku 4.5 executor. The executor has the advisor tool (beta, type `advisor_20260301`, Messages API), through which it consults a stronger advisor model. The task is to rename a configuration key across a repository.

1. **`grep` and `cat` locate every use of the key.** No consult is needed yet. The block classes this as orientation, and its Hard rule says `ls`, `cat`, `grep` and `find` are not state-changing.
2. **`advisor()` runs before any edit.** The Hard rule requires an advisor call in the same or an earlier turn before the first `write_file`, `edit_file` or state-changing bash call. It is a checkpoint, not a difficulty judgment, so even a one-line edit needs it.
3. **The advice conflicts with the evidence.** The advisor suggests editing a loader, but the earlier `grep` output points to a generated file. The executor does not silently switch. It raises the conflict in one more call, in the pattern "I found X, you suggest Y, which constraint breaks the tie?"
4. **Edits are made and the executor's own test passes.** The advisor had warned about old deployments that still read the former key. A passing self-test does not refute that warning. It shows that the test does not check what the advice checks. The block allows adapting when a followed step fails empirically or primary-source evidence contradicts a specific claim.
5. **An error recurs.** Being stuck is another trigger for a consult, as is considering a different approach.
6. **The change is committed, then `advisor()` runs again.** The commit comes first because the call takes time. A session that ends mid-call keeps a committed change and loses an unwritten one.